`pricing.overrides` is an optional field in the `gateway.yaml` of a Claude apps gateway. It holds rows of contracted rates that the spend meter uses in place of list price. Each row has the shape `{upstream, model, input, output, cache_read, cache_write_5m, cache_write_1h}`, and the rates are in USD per million tokens. Every rate must be greater than 0 and at most 10000. On Claude Code versions before v2.1.334, a row uses `cache_write` in place of the two cache write keys.